**Migrating from the Messages API to Claude Managed Agents. My parser matches `content_block_delta` and never fires. Did something break?**

Nothing broke; the wire format differs on purpose. Event deltas, the beta preview feature in Claude Managed Agents, use the delta type `content_delta` inside an `event_delta` event, so a match on `content_block_delta` finds nothing. Renaming the string won't be enough, because a Messages API accumulator does not carry over unchanged. A previewed `agent.message` gets one `event_start` followed only by `event_delta` events. Individual content blocks have no start or stop events, and the previewed event has no stop event of its own. End the preview when the buffered `agent.message` with the same `id` arrives, or when `span.model_request_end` arrives without it.